`ZOOM_WHITEBOARD_MCP_ACCESS_TOKEN` is the environment variable in which the Zoom plugin's bundled Whiteboard MCP connector expects its token. The plugin is partner-built and lives in the GitHub repository anthropics/knowledge-work-plugins. Its README says to export bearer tokens before using the bundled MCP servers, and shows the Whiteboard one set to a Zoom user OAuth access token:

```bash
export ZOOM_WHITEBOARD_MCP_ACCESS_TOKEN="your_zoom_user_oauth_access_token"
```